A wedding planning platform was an early adopter, and its vendor-coordination assistant still uses the connection set up back then. Before trying a repair, the developer looks at its admin page in claude.ai and notices a small **Beta** label.

The label marks a research preview MCP tunnel. Any one of three signs on the tunnel's page identifies this kind:

- a **Beta** badge
- **Beta token**
- no **Connect tokens** section

For a research preview tunnel, the Claude Enterprise setup repair steps, such as running setup again or revoking an unused certificate authority (CA), apply only on release 3.0.0 or later. The developer therefore checks the release before running anything. On 3.0.0 or later, the repairs can be followed. On an earlier release, the options are to follow the upgrade from research preview or to contact the Anthropic account team.